Every change request at a rail-signalling manufacturer needs a rollback field filled in. A developer adding safeguards to the company's internal Claude documentation assistant is tempted to write "revert settings" and move on.

That answer would be wrong for Enterprise Frontier Safeguards (EFS), a beta feature on Claude Platform, because its three setup steps differ:

- **Getting access for the organization:** the company can't undo it by itself. Removing access means contacting the Anthropic account team.
- **Attaching a customer-managed key:** there is no rollback, because attaching it is permanent.
- **Using customer-owned storage:** this is partly reversible. The company can change its bucket or stop using it, but stopping takes the workspace off EFS.

The developer writes one line per step in the rollback field and gets the plan agreed before anyone starts in the Claude Console.